**Finding the input type for a hook event (TypeScript Agent SDK)**

Each hook event in the TypeScript Agent SDK has its own input type, and the name follows from the event: add `HookInput` to the end. `SessionStart` gives `SessionStartHookInput`, `PreToolUse` gives `PreToolUseHookInput`, and `PostToolUse` gives `PostToolUseHookInput`. These types share a common base, `BaseHookInput`, which supplies fields such as `session_id` and `cwd`. Taken together as a union, they form the type `HookInput`.

```typescript
function onPostToolUse(input: PostToolUseHookInput) {
  const asUnion: HookInput = input;
  console.log(asUnion.cwd);
}
```